A developer who packages a workflow for Claude as an Agent Skill needs a place to name it, describe it and spell out the steps. Naming and describing happen in YAML frontmatter at the top, where `name` and `description` are both mandatory:

```markdown
---
name: your-skill-name
description: Brief description of what this Skill does and when to use it
---
```

Below the closing `---`, the usual layout is a title, clear step-by-step guidance under `## Instructions`, and concrete usage cases under `## Examples`. The file that holds all of this is `SKILL.md`, and no Skill is complete without it.